In a robotics company's server room sits a small Kubernetes cluster that belongs to no cloud provider. A developer wants agents there to parse firmware test logs and isn't sure the nodes support an isolated container runtime.

Self-hosted Claude Managed Agents covers this cluster with `platform: generic`. It needs a RuntimeClass for gVisor or another sandboxed runtime, and the name of that RuntimeClass goes in `runtimeClass.name` in `cma-values.yaml`:

```yaml
platform: generic
runtimeClass:
  name: <your-runtime-class>
```

The upstream Agent Sandbox controller with its extensions and a network plugin that enforces NetworkPolicy are required too.

Should the nodes turn out unable to run gVisor or Kata, sandboxes can run under `runc`. That fallback is open to Amazon EKS, Azure Kubernetes Service, and generic clusters. It has a cost: sandboxes then share their node's kernel, which isolates them less.